OAuth Client ID Metadata Documents let an MCP client use an HTTPS URL as its client ID, with JSON metadata published at that address. According to SEP-991, the Model Context Protocol proposal created on 2025-07-07, they offer a single mechanism that serves two kinds of server: open servers, and servers that want to restrict which clients can be used. The alternatives to the proposal lack this property, because they make clients and servers implement different mechanisms for the open case and the protected case.